Developers of a streaming Claude API application have a choice about what users receive while the model reasons. They can send nothing readable during that phase, offer a readable summary, or pass along the brief progress notes that some models, not all, write between tool calls. All three outcomes are selected in one place: the `display` field, which belongs to the request's thinking configuration.